**Sharing options for messages and emails in Claude for Android**

Sharing options in Claude for Android let a drafted message or email open in the phone's messaging or email app with the content pre-filled. The feature uses Android's sharing system and needs no permissions. If the options don't appear, first check that messaging and email apps are installed and set up on the device. If they are, try clearing the Claude for Android cache in the device settings.